Claude Code Projects, the public beta in which Claude coordinates work across parallel threads, can be turned on by an Owner on Team and Enterprise plans. A member who can't see the **Projects** item should ask an Owner to turn Projects on. The same request applies when the message "Project coordinator is off for your organization" or "Projects aren't available to you right now" appears. Members on a custom role should ask the Owner to check the permissions that their role needs.